**What actually turns off a service account key in a workspace?**

*We took Priya out of our Claude Platform workspace last month. She had generated the service account key that our deploy pipeline uses, and the pipeline is still calling the Claude API without errors. Is this a bug? And how would we cut it off if we wanted to?*

It's the intended behavior. A service account key is not tied to the human who created it, so it keeps working after that user is removed. What governs the key is the service account's own place in the workspace. Remove the service account from the workspace, and its key stops working there shortly afterward. Priya's departure changed nothing for the pipeline because the service account is still in the workspace.